Cache writes stay small after the first turn of a long Claude API conversation if each request stores only what the conversation has gained. In a run on `claude-sonnet-4-5` that the Claude Cookbook published on August 14, 2024, writes dropped from 187,360 tokens on the opening turn to 36 on the second, 258 on the third and 305 on the fourth. The earlier prompt was not stored a second time. The run got this result from prompt caching by shifting its breakpoint, `"cache_control": {"type": "ephemeral"}`, onto the newest user message every turn.